Using the AI analysis tools when Claude is connected to New Relic takes more than an account and the right permissions. A New Relic account, enabled MCP access and a user role with MCP read permission are on the connector's prerequisite list, and the AI analysis tools add one further item. According to the New Relic connector's listing in the Claude marketplace, that item is New Relic's Advanced Compute add-on.